**Q: I sent thinking as `enabled` to `/v1/chat/completions`, but my OpenTelemetry trace says `adaptive`. I thought spans recorded exactly what I sent?**

Not on this endpoint. The Claude API's OpenAI-compatible endpoint, `POST /v1/chat/completions`, translates your request into a Messages API request. On the `anthropic.chat.completions.create` span, attributes that come from a request or response field therefore have the Messages API value, and that value can differ from what you sent or received. Your case is an example: `anthropic.thinking.type` reads `adaptive` when the endpoint converts `enabled` to adaptive thinking. The exceptions are the attributes that this span defines for itself: `gen_ai.response.finish_reasons`, `anthropic.request.id`, `gen_ai.response.time_to_first_chunk` and `gen_ai.output.messages`.